Thinking blocks with empty text are complete blocks in a Claude API response: the `signature` holds the reasoning in encrypted form. On Claude models with preserved thinking, callers are expected to send back each response's whole `content` array, in order, with these blocks included. Middleware that relays responses, whether a library, a proxy or a gateway, should hand them to the caller and apply no filter that discards them for having no text.